A museum's exhibit-lighting controller offers tools for agents at a private address, but an outside contractor manages the DNS name that points to it. The developer of a gallery operations agent is uneasy about trusting a name that someone else can change.

Self-hosted Claude Managed Agents can allow such a Model Context Protocol (MCP) server, a service that gives agents tools, by IP address. That is the right choice when you don't control the DNS records, or when the server is outside `10.0.0.0/8`, `172.16.0.0/12`, and `192.168.0.0/16`.

The developer adds the address to `mcp.allowed_hostnames`, applies the change, and uses the address in the agent's MCP server URL. Two conditions apply. The MCP server's certificate must include the address. The address should also be listed only if the other allowed MCP servers are trusted, because they can redirect requests to it.